`/seo-audit` is the command for the `seo-audit` skill in the Marketing plugin, published in Anthropic's GitHub repository anthropics/knowledge-work-plugins. It runs a comprehensive SEO (search engine optimization) audit that covers keyword research, on-page analysis, content gaps, technical checks and competitor comparison. The result is a prioritized action plan that a marketer can execute immediately, with its items split into quick wins and strategic investments.